**Q: As far as I know the Claude desktop app is Mac and Windows only, so on Ubuntu I'm stuck with the terminal for Claude Code. Right?**

No, there is a Linux version. The Claude desktop app for Linux is in beta, and it is offered for Ubuntu and Debian, where you install it with apt or from a .deb package. After installation, launch Claude from your application launcher, sign in with your Anthropic account, and click the **Code** tab at the top of the sidebar to use Claude Code through a graphical interface. As on macOS and Windows, the standard setup requires a Pro, Max, Ultra, Team, or Enterprise subscription.